`read:compliance_user_data` is the scope that a Compliance Access Key needs in order to call either remote session endpoint of the Compliance API: the list at `GET /v1/compliance/apps/sessions/remote` and the transcript call at `GET /v1/compliance/apps/sessions/remote/{session_id}/messages`. These endpoints, available only to Claude Enterprise organizations, are metered twice. Each request counts against the shared Compliance API rate limit and also against a second request budget that is specific to the two remote session endpoints.